**Q: Where is the agent actually defined in the Linear quickstart? I'm guessing the system prompt is a string somewhere in the TypeScript source.**

The system prompt is in a Markdown file. In the Linear × Claude Managed Agents quickstart (anthropics/claude-quickstarts), the agent is defined in `agents/linear-assistant.md`, whose frontmatter is the configuration and whose prose is the system prompt. The environment has its own file, `environments/linear-assistant.yaml`. The `ant` CLI reads both when you run:

```bash
ant apply agents environments
```

`ant apply` shows the plan first and creates the agent and the environment once you approve. It writes their IDs to `claude-lock.json`, and the bridge reads the IDs from there.